`/remote-control` is a Claude Code command that lets you control a local session from your phone or the web. To have this for every session, open `/config` and turn on "Enable Remote Control for all sessions". Remote control is off by default and may be disabled by your organization's policy. A "not available" response likely means that your admin has not enabled it for your workspace.